**What a Ruby MCP tool accepts and what it returns**

A tool in the Model Context Protocol (MCP) is a function that an LLM can call, with user approval. In the MCP Ruby SDK, a tool is a subclass of `MCP::Tool`. The `get_forecast` tool from the Ruby weather server tutorial shows each stage of a call.

Arguments are described by `input_schema`. A constraint such as `minimum: -90` on `latitude` is published in the schema that clients see, and the SDK turns away any call that violates it before the tool's own code starts.

A successful call produces its answer twice:

```ruby
MCP::Tool::Response.new(
  [{ type: "text", text: text }],
  structured_content: forecast
)
```

The first argument is `content`, the text that the model reads. The keyword `structured_content` carries the same data as JSON that matches the tool's output schema, so that applications can use it directly.

For `get_forecast`, the structured form has three top-level fields: `latitude`, `longitude` and `periods`. Every entry in `periods` contains `name`, `temperature`, `temperature_unit`, `wind_speed`, `wind_direction` and `detailed_forecast`. The text form lays out each period as readable lines and places `"\n---\n"` between periods.

The remaining case is a failed request to the weather service. The tutorial's tools then return `error_response` with a message:

```ruby
return error_response("Unable to fetch detailed forecast.") unless forecast_data.is_a?(Hash)
```

This reaches the client as a tool result marked as an error, which lets the model see what went wrong.